The value -4 appears as the split index when Anthropic's example Python loop for the Claude API preserves two exchanges and summarizes the rest. It comes from `split = -2 * KEEP_TURNS` with `KEEP_TURNS = 2`, and `history[split:]` then opens on a `user` message. The multiplier is two because this keep-tail compaction loop (beta) counts one `user` message plus its `assistant` reply as a single turn.